**Starting one session with a customer store and a catalog store**

A shopping agent that needs both a customer's notes and the brand's catalog notes gets them in a single session-creation call. Claude Managed Agents (public beta, API subject to change before general availability) accepts as many as eight memory stores per session, each described by its own dictionary. In the Anthropic Python SDK those dictionaries go into the `resources` argument of `client.beta.sessions.create`:

```python
customer_entry = {
    "type": "memory_store",
    "memory_store_id": store.id,
    "access": "read_write",
    "instructions": "This customer's personal preferences.",
}
catalog_entry = {
    "type": "memory_store",
    "memory_store_id": catalog.id,
    "access": "read_only",
    "instructions": "Brand-wide product guidance. Consult before recommending items.",
}
session = client.beta.sessions.create(
    agent={"type": "agent", "id": agent.id, "version": agent.version},
    environment_id=environment.id,
    resources=[customer_entry, catalog_entry],
)
```